A backend developer new to Windows has written a headless meeting bot. The authentication call returns without error, and then the program waits forever for a reply that never comes. The Zoom plugin's Windows Meeting SDK skill (Anthropic's knowledge-work-plugins repository) warns about exactly this: callbacks from the Zoom Meeting SDK for Windows, including the authentication callback after `SDKAuth`, will not fire unless the app runs a Windows message loop. The skill's example loop is:

```cpp
while (!done) {
    MSG msg;
    while (PeekMessage(&msg, NULL, 0, 0, PM_REMOVE)) {
        TranslateMessage(&msg);
        DispatchMessage(&msg);
    }
    std::this_thread::sleep_for(std::chrono::milliseconds(100));
}
```

The outer loop runs until `done` is set. On each pass the inner loop drains pending messages with `PeekMessage`, `TranslateMessage` and `DispatchMessage`, and then the thread sleeps for 100 milliseconds.